**Batch transcription of Zoom RTMS audio on a local model**

`16000 * 10`, described in a code comment as 10 seconds at 16kHz, is the buffer length that triggers transcription in the Zoom plugin's local RTMS example (anthropics/knowledge-work-plugins). Until `audioBuffer.length` reaches that `BUFFER_SIZE`, incoming audio is only joined on with `Buffer.concat`; nothing is streamed. At the threshold, the whole buffer is transcribed and replaced by an empty one. The transcriber is Whisper, created from `whisper-node` as `new Whisper("base.en")`.

```javascript
audioBuffer = Buffer.concat([audioBuffer, buffer]);
if (audioBuffer.length >= BUFFER_SIZE) {
  const transcript = await whisper.transcribe(audioBuffer);
  audioBuffer = Buffer.alloc(0);
}
```